One product photograph, several destinations: a designer at a bicycle maker needs the same picture in different sizes and formats for the shop page and for social posts. The picture is stored in Adobe Experience Manager (AEM), where such versions of an asset are called renditions. The Claude marketplace listing for the Adobe Experience Manager plugin says that the plugin can search for assets and generate renditions of them in AEM. The listing names several image tasks: resizing or converting an image, finding and applying Smart Crop, and creating a channel-specific rendition for social and marketing channels. The designer would describe the photograph she is looking for and the version she needs in plain words, since the listing presents the plugin as working from descriptions instead of the AEM user interface.